The `subagents` setting decides whether a Claude Managed Agents (beta) agent of type `multiagent_20261001` delegates tasks to other agents. For an agent that is moving from `coordinator` with an advisor model and no subagents, disabling the whole setting keeps delegation off:

```json
{
  "multiagent": {
    "type": "multiagent_20261001",
    "subagents": { "type": "disabled" },
    "advisor": { "type": "enabled", "model": "claude-opus-5-6" }
  }
}
```

Disabling only `subagents.inline_agents`, the setting for subagents that the agent defines itself, while listing no agents is rejected with a 400 error. This type and advisor models aren't available on Amazon Bedrock.